Two deployments share one codebase at a drone-mapping company: one on the Claude API, one on Amazon Bedrock. The flight-report procedures live in GitHub, and the developer hopes both agents can pick them up from there.

Only part of that plan holds. In Claude Managed Agents (beta), skills, which are reusable bundles of domain expertise, reach an agent either through its `skills` array or from a GitHub repository mounted on the session. The repository route finds skills at `.claude/skills/<skill-name>/SKILL.md` at session start, with no upload needed. It runs in cloud sandboxes, not self-hosted ones, and depends on the agent's `read` tool being enabled. Those skills load without a review step, so only trusted repositories should be mounted.

Amazon Bedrock is the exception. Agents there get skills from folders, and neither the Skills API nor a GitHub repository is involved.